Neither semantic models nor pre-configuration is needed before an AI assistant starts on real-world data, according to one listing in the Claude marketplace. The wording there is "Works with real-world data without requiring semantic models or pre-configuration." That claim belongs to MotherDuck, the integration that links AI assistants to a user's MotherDuck data warehouse.